**Q: The helper, delegate and subscribe pattern in Zoom's Video SDK is only for audio and video, right? I assume chat and recording use something else.**

That assumption is mistaken. The Video SDK Linux guide in the Zoom plugin for Claude (part of Anthropic's knowledge-work-plugins repository) applies the same three steps well beyond media: get the singleton or helper, implement the delegate, then subscribe and use. It lists ten areas that the pattern covers: video subscription, audio processing, screen sharing, raw data capture, raw data injection through virtual devices, recording, live streaming, transcription, commands and chat. Chat and recording are both on that list, and each has its own helper on the main SDK object, reached through `getChatHelper()` and `getRecordingHelper()`.